Lena, a platform engineer, pointed Claude Cowork's monitoring data at her team's dashboards, expecting usage counts and performance numbers. Browsing the incoming records, she found the text that colleagues had typed.

Nothing is misconfigured. Cowork's OpenTelemetry export, which sends operational telemetry to an organization's observability stack, includes prompt content by default. If company policy requires that prompts stay out of that stack, the place to filter them is the collector. Claude Code behaves differently: its telemetry is operational data by default, and logging prompts is a documented opt-in that the engineering team turns on.

Lena should not treat the prompts in her dashboards as the official content record either. In a Claude Enterprise rollout, OpenTelemetry is optional and shows how the surfaces are running, while the Compliance API is the record to rely on for content. "Monitor Claude Cowork activity with OpenTelemetry" covers the export.